# Replace or update in place: the arguments of `anthropic_beta_tunnel_certificate` compared

In the Anthropic Terraform provider, now in public beta, `anthropic_beta_tunnel_certificate` attaches a CA (certificate authority) certificate to a tunnel. Its three arguments react differently when edited. A *replacement* means that Terraform destroys the resource and re-creates it. An *in-place update* keeps the existing resource.

| Argument | Type | Holds | Effect of a change |
|---|---|---|---|
| `ca_certificate_pem` | String | One PEM-encoded X.509 CA certificate | A different certificate causes replacement |
| `tunnel_id` | String | The tunnel's ID (`tnl_...`) | Replacement |
| `betas` | List of String | Extra `anthropic-beta` header values | In-place update, when only this list changes |

The strictest content rules belong to `ca_certificate_pem`. Its maximum size is 8KB, it must contain exactly one certificate, and private-key material is not allowed in it.

`tunnel_id` has no in-place path at all. Any change to the tunnel ID destroys the certificate resource and creates it again.

`betas` is the exception among the three. Its entries are sent in the `anthropic-beta` header on top of two other sets of values: `mcp-tunnels-2026-06-22`, which goes out in every case, and whatever the provider's own `betas` setting lists. An edit confined to this list leaves the resource in place. Should the API stop accepting one of the listed values, correct the list and then run:

```shell
terraform apply -refresh=false
```